Two configurations measured on the same public benchmark can be affected by different amounts, even though they face identical problems. One Claude model or setting may get a larger score increase than another, and their costs may also move by different amounts. The possible cause is prior contact with the benchmark's tasks during training. Anthropic names this caveat in "Optimizing for cost and intelligence," its Claude Platform guide, and recommends confirming comparisons on your own tasks.